**I assumed Haiku doesn't think unless asked, so I capped output tightly for a short classifier. Is that safe on Claude Haiku 5.5?**

That assumption doesn't hold for Claude Haiku 5.5. Thinking is on by default, and its tokens count toward `max_tokens`, so a limit sized for a one-word label leaves no room for it.

You can lower `output_config.effort` to get less thinking, or turn thinking off with `thinking: {"type": "disabled"}`, which is accepted at `high` effort or below and returns a 400 error at `xhigh` or `max`. Disabling it has a cost in flexibility: effort can no longer change mid-conversation, and a per-message `output_config.effort` at a different level returns a 400 error. Keep adaptive thinking if you want effort to vary per turn.